`"my-tools"` is the example name that joins two entries in a Python `client.beta.agents.create` call for Claude Managed Agents (beta). It is the `name` of an MCP (Model Context Protocol) server in `mcp_servers`, and the `mcp_server_name` of an `mcp_toolset` in `tools`. Together the entries give the agent that server's tools. Create the agent once during setup and reuse its ID.

```python
agent = client.beta.agents.create(
    name="MCP Agent",
    model="claude-opus-5-6",
    mcp_servers=[
        {"type": "url", "name": "my-tools", "url": "https://my-mcp-server.example.com/sse"},
    ],
    tools=[{"type": "mcp_toolset", "mcp_server_name": "my-tools"}],
)
```